**`view`, `str_replace`, `create`, `insert`: the handler's cases**

These four command names are the branches of a handler for the Claude API text editor tool (`str_replace_based_edit_tool`). `view` reads and returns file contents. `str_replace` replaces text in a file. `create` makes a new file, and `insert` adds text at a location. In Python, with `command` already read from the tool call's input, the skeleton looks like this:

```python
match command:
    case "view":
        pass  # Read and return file contents
    case "str_replace":
        pass  # Replace text in file
    case "create":
        pass  # Create new file
    case "insert":
        pass  # Insert text at location
```